Brand-style, a skill in Anthropic's Small Business plugin, covers the case where an owner picks Notion or Canva as the output format but that connector is not connected. It tells Claude to do three things: store the preference anyway, say that deliverables fall back to visual artifacts (styled pages viewed in place) until the connector is connected, and offer to help connect it.